**Q: Getting a 400 about thinking blocks after trimming history. The cloud I use for Claude has no `drop_block` option. Recovery?**

Strip the thinking and retry, and both record and persist that strip. The 400 comes from the preserved-thinking check: on models such as Claude Fable 5.2, the API requires the system prompt, tools and messages before a `thinking` block to match what the block's `signature` recorded, and trimming history is an edit. The check runs on cloud platforms even where its controls aren't offered. On such a platform, the opt-in test of replaying requests with `drop_block` to see which blocks fail does not apply. Persisting the strip matters because the same stale block fails again on every later request that replays it.